Anil's newsroom agent can hand a draft to the saved headline-writer agent as a separate thread, but the multi-step programs it writes have no access to that same helper. He listed the helper once and assumed that covered everything.

A `multiagent_20261001` configuration in Claude Managed Agents (beta) keeps two separate lists of saved agents. `subagents.predefined_agents` serves spawned session threads, and `workflows.predefined_agents` serves the plans that workflow runs follow. An agent in one list is not added to the other, so Anil names the helper in both (placeholder ID shown).

```json
"multiagent": {
  "type": "multiagent_20261001",
  "subagents": {"type": "enabled", "predefined_agents": ["HEADLINE_AGENT_ID"]},
  "workflows": {"type": "enabled", "predefined_agents": ["HEADLINE_AGENT_ID"]}
}
```

Each list holds at most 20 agents and defaults to null; null and an empty list both mean no predefined agents. `POST /v1/agents` requires the header `anthropic-beta: managed-agents-2026-04-01`.